**Stop timeout with non-default shutdown settings**

The rule of adding 80 seconds to `--drain-wait-sec` holds only while a Claude Code self-hosted runner's other shutdown settings stay at their defaults. After changing them, let the runner do the arithmetic: launch a single one with the flags you plan to use and read its startup log. The minimum time your supervisor should allow after `SIGTERM`, with the drain wait counted in, appears in the line `This runner needs up to`. A runner using `--defer-shutdown-max-min` (v2.1.238 or later) prints a larger figure afterward, which takes precedence. This concerns self-hosted environments, a Team and Enterprise public beta.